Values sent by clients can end up in the log of a self-hosted Claude Managed Agents server if it records the error messages of `4xx` and `5xx` responses, since a message may quote one. The server omits those messages until `logging.errors` is `true`. Its other log defaults are `text` format and `info` as the lowest level, changed through `logging.format` (`json`) and `logging.level` (`debug`, `warn`, or `error`). This example changes all three:

```yaml
logging:
  format: json
  level: debug
  errors: true
```